A 12-hour Hourly Forecast and a 10-day Daily Forecast are two of the weather widgets available in Claude through one marketplace plugin. The other six are Government Alerts, Interactive Radar Map, Historical Weather, Today/Tonight, MinuteCast™ and Current Conditions. Together these make up the widget features named in the Claude marketplace listing for AccuWeather®.